Two rules in a sample support desk depended on prompt text: never printing a full street address, and creating a return only when the order is eligible. Shifting them into tools called for input from owners. One question was whether the address could be masked in what the `get_account` tool outputs, so that the prompt is not relied on. The other was whose sign-off is needed to put the eligibility check inside `create_return`. Both appear among the open questions in the 2026-10-08 support-desk example plan of Anthropic's single-agent-loop-kit.